So that one empty system does not hold up the rest, a prospect's files are searched for in parallel across the CRM (Redtail, Salesforce or Wealthbox), the firm's document store and email, with a single exception for the case of two connected CRMs. Where none of those three kinds of system is connected, Claude should state that plainly and have the advisor upload the files. These instructions come from the prospect-intake skill in Claude for Financial Advisors, Anthropic's plugin for advisors.